`event["contentBlockDelta"]["delta"]["text"]` is the path to the generated text chunk inside an event from Amazon Bedrock's `converse_stream`, the function that streams Claude's replies. The stream also yields other event types, such as `messageStart` and `metadata`, so Python code should first filter with `if "contentBlockDelta" in event:` and read the path only for events that pass. Here `response` is the value `converse_stream` returned:

```python
for event in response["stream"]:
    if "contentBlockDelta" in event:
        chunk = event["contentBlockDelta"]["delta"]["text"]
```